**Case Study: Telling a Budget Pause from a Wait for Input**

A support tool built on Claude Managed Agents shows a "reply to agent" button whenever a session goes idle. It learns of idleness through webhooks, the signed notifications that Anthropic POSTs to an HTTPS endpoint. An idle session may be awaiting input, or it may be paused at its session budget. In the second case further `user.message` events return a 400, and only changing or removing the budget resumes the session.

The Python SDK handler begins like this:

```python
event = client.beta.webhooks.unwrap(
    request.get_data(as_text=True),
    headers=dict(request.headers),
)
data = event.data
if data.type == "session.status_idled":
    session = client.beta.sessions.retrieve(data.session_id)
```

The retrieval is needed because the webhook body is thin by design. It supplies the event type and resource IDs, and omits details such as `stop_reason`, `outcome_evaluations` and credential secrets.

Retrieval still does not explain the stop, since the session object has no `stop_reason` field either. The tool has to list the session's events, find the latest `session.status_idle` event and read its `stop_reason`. A value of `budget_reached` means the tool should hide the reply button and offer a budget change.

Two similar strings appear in this flow. The handler matches `session.status_idled`, a webhook `data.type`, and then looks for `session.status_idle`, a server-sent events (SSE) type. The namespaces are separate, so a handler that compared `data.type` with the SSE constant would never match. The same split applies to outcome grading: webhooks use `session.outcome_evaluation_ended`, while the stream uses `span.outcome_evaluation_end`.